Someone who wants to trace a failed deployment, check cloud costs, toggle a feature flag or ship a build on the Harness Platform can ask Claude to do it rather than switching tabs. That is the claim made in a Claude marketplace listing, which states that Claude "acts directly on Harness." The plugin behind that listing is named Harness.